Leftover eval budget is burning a hole in the pocket of a team that builds a crossword-clue generator on Claude. Their eval-driven search for a cheaper setup has already settled: no untested pairing of model and effort level projects below the current winner's cost, and the trigger for extending the search is quiet. Someone suggests spending the remainder on three more pairings, "to be sure."

That is the habit the stopping rule for the model×effort walk forbids. Each pairing is called a cell and the current winner is the incumbent; once the walk has stopped on the incumbent, extra cells are not probed for reassurance. If the team wants information from beyond the walk, there is one sanctioned purchase: the declared quality-reference cell. They run that cell if they want the outside view, and otherwise treat the incumbent's model and effort level as the result.